**Glossary: terms for monitoring outcomes in Claude Managed Agents (beta)**

**Outcome.** A task given to a session through a `user.define_outcome` event, with a description and a rubric. The agent iterates, a separate grader scores each iteration against the rubric, and the agent revises.

**`span.outcome_evaluation_end`.** The event emitted when the grader finishes an iteration. Its `result` field determines what happens next. Watching the event stream for it is one of the two ways to track an outcome's status.

**`outcome_evaluations`.** A field on the retrieved session object. Reading it is the second way to track status, suited to a client that polls instead of streaming.

**Terminal result.** One of four values of `result`: `satisfied`, `max_iterations_reached`, `failed` or `interrupted`. A new outcome may be chained only after one of these. The fifth value, `needs_revision`, is not terminal, because the agent begins another iteration.

**`requires_action`.** The `stop_reason` of a session that is waiting on the client. In this state the session accepts a restricted class of events.

**Settle events.** That restricted class. A steering `user.message` sent mid-outcome does not belong to it, and neither does a chained `user.define_outcome`, so at `requires_action` each is rejected with a 400.

**Async tools.** A session feature that loosens the previous rule in one respect: with async tools, the steering `user.message` is usually accepted at `requires_action`. The exception is stated for the message only, and "usually" is not a guarantee.

**Session outputs.** The mechanism by which any Managed Agents session hands files back: the agent writes to `/mnt/session/outputs/`, and the client fetches through the Files API scoped by the session ID. Outcomes reuse this mechanism and have no delivery channel of their own. Self-hosted sandboxes have no such directory.